The default timeout in the Anthropic Ruby SDK is 10 minutes for a non-streaming request. A request that hits this limit produces an `Anthropic::Errors::APITimeoutError`. Timing out doesn't necessarily end matters at the first attempt, because the SDK retries timed-out requests by default. The `timeout` option changes the limit, and `max_retries` configures or disables the retries.

```ruby
anthropic = Anthropic::Client.new(
  timeout: 20 # 20 seconds (default is 10 minutes)
)
```